OpenCV's `cv::VideoCapture` reads the video file in the Zoom plugin's virtual camera example for the Windows Meeting SDK. When a read fails, the code resets `cv::CAP_PROP_POS_FRAMES` to 0 so the video loops. Each frame is converted from BGR to YUV420 with `cv::cvtColor`, and a 33 ms sleep per frame holds the rate at 30 fps.

```cpp
cv::VideoCapture cap(video_source_);
cv::Mat frame;
if (!cap.read(frame)) {
    cap.set(cv::CAP_PROP_POS_FRAMES, 0);  // Loop video
}
cv::Mat yuv;
cv::cvtColor(frame, yuv, cv::COLOR_BGR2YUV_I420);
```